The Video to Text plugin, made by Pagespool, carries the developer tier "Verified" in the Claude marketplace. Verified plugins come from developers whose identity Anthropic has verified, so the label is a statement about the identity of the developer behind the plugin. Video to Text transcribes a video into a readable transcript with times and speakers.